**Q: Moving Claude Haiku 4.5 traffic from the Google managed option on Google Cloud to the Anthropic managed one. Same model string?**

No, one character changes. Claude Models on Google Cloud comes in two offerings, and each has its own ID for Claude Haiku 4.5:

| Offering | Model ID |
| :-- | :-- |
| Google managed | `claude-haiku-4-5@20251001` |
| Anthropic managed | `claude-haiku-4-5-20251001` |

The Google managed form joins the name and date with an `@`. The Anthropic managed form uses a hyphen, which makes it identical to the ID on the Claude API. For your move, replace the `@` with a hyphen wherever the string appears in your configuration.